**Q: Where does the exam-forecast skill save its forecast, and what happens if I find another old exam halfway through the semester?**

The skill, part of the law-student plugin in Anthropic's claude-for-legal repository, tells Claude to write the forecast to this path:

```
~/.claude/plugins/config/claude-for-legal/law-student/exam-forecasts/[class]/forecast-[YYYY-MM-DD].md
```

The `[class]` placeholder stands for the class being forecast, and the file name carries the date in year-month-day form. Forecasts are versioned. When a student gets another past exam mid-semester, the instruction is to re-run the skill and append the result.